**How do I model an MCP server's scope in Keycloak for Managed Agents?**

*Our MCP server has a few named scopes. What exactly do I create in Keycloak for each, so agents from our self-hosted Claude Managed Agents deployment can use them?*

Create one client scope per MCP server scope in the realm that accepts the deployment's workload authorization grants, and give it the scope's name. On its **Settings** tab, turn on **Include in token scope**. On **Mappers**, add an **Audience** mapper with the MCP server's URL in **Included Custom Audience**.

Each client scope also needs its realm role assigned on the **Scope** tab, since a scope with no role goes to every agent. Finally, add the client scope to the deployment's client as optional. Repeat these steps whenever the MCP server gains a scope.